Eight things are on display in a sample data-analyst skill from Anthropic's knowledge-work-plugins repository, by the sample's own account. Its frontmatter is complete and carries a description that triggers the skill. It has SQL notes specific to the dialect, separates ambiguous entities clearly and includes a glossary of terminology. Standard filters come as SQL ready to copy and paste, and metrics are defined with formulas. It also offers navigation to reference files and query examples that are real and runnable. The list ends `references/example-output.md`, the example file of the `data` plugin's `data-context-extractor` skill.